**Q: I installed the feature-dev plugin today. Is the whole seven-phase process the only way to use it? Sometimes I only want a review.**

It isn't the only way. Anthropic's Feature Development Plugin recommends the full 7-phase workflow for new features, started with a command like this:

```bash
/feature-dev Add rate limiting to API endpoints
```

Its three agents can also be invoked manually with a natural-language request. These examples cover exploring a feature, designing an architecture and reviewing code:

```
"Launch code-explorer to trace how authentication works"
"Launch code-architect to design the caching layer"
"Launch code-reviewer to check my recent changes"
```

The last request fits your case, since `code-reviewer` can be invoked after writing code.